`approval_required` is an HTTP 400 error from the Claude API's beta Create Workspace endpoint (`POST /v1/organizations/workspaces`). It means that the request tried to turn off Anthropic's human review, the `inference_data_privacy.human_review` setting, and the organization doesn't hold Anthropic's approval for that change. Approval is requested by contacting Anthropic support. The `inference_data_privacy` field requires `efs-2026-10-01` in the `anthropic-beta` header.